**Q: Parsing the response from Grafana's `/api/ds/query`. Where's the data, and how do I spot a failed query?**

`POST /api/ds/query` responds with Grafana data frames, grouped under `results` by the `refId` that each query carried in the request. The grafana-api skill in Anthropic's claude-tag-plugins repository shows this shape:

```
{"results": {"<refId>": {"frames": [{"schema": {...}, "data": {"values": [[...], [...]]}}]}}}
```

Every frame has a `schema` object and a `data` object, and the arrays of values sit in `data.values`. On error, `results.<refId>.error` and `results.<refId>.errorSource` are set and `frames` is empty. When a `refId` comes back without frames, check those two fields under the same `refId`.